**I always grab CI tools from `releases/latest` so they stay current. Fine to do that for `mcp-publisher` too?**

Don't. The `releases/latest` URL is mutable, and the example GitHub Actions workflows for publishing to the MCP Registry avoid it. They pin `mcp-publisher`, the registry's publishing tool, to one release with a job-level environment variable:

```yaml
jobs:
  publish:
    env:
      MCP_PUBLISHER_VERSION: v1.8.1
```

That variable feeds both the download URL and the certificate identity used when cosign verifies the archive's Sigstore bundle. To upgrade, deliberately change `MCP_PUBLISHER_VERSION` to the release tag you intend to use, rather than switching back to `releases/latest`. The MCP Registry is in preview, so breaking changes may occur before general availability.